`POST /v1/memory_stores/{memory_store_id}/memory_versions/{version_id}/redact` scrubs the content from one historical memory version, an immutable snapshot in a Claude Managed Agents memory store (public beta, header `agent-memory-2026-07-22`). Its intended uses are leaked secrets, PII and user-deletion requests. Credentials, API keys and tokens should never be written to a memory store; if one already has been, delete the memory and redact the affected versions. The Python SDK equivalent:

```python
client.beta.memory_stores.memory_versions.redact(version_id, memory_store_id=store.id)
```